The 1-hour duration of Claude's prompt cache wins on Claude Sonnet 5.5 and Claude Opus 5.5 when each turn is preceded by a pause longer than 5 minutes and few pauses exceed an hour. The alternative is keep-alive requests, extra calls that refresh the 5-minute cache while the conversation waits. In Anthropic's measurements on these two models, keep-alive requests cost a few percent more than the 1-hour duration at 6-minute pauses and over 50% more at 45-minute pauses.